Fingerprint is a plugin in the Claude plugin marketplace on claude.com, where its listing carries the short description "Fingerprint Device Intelligence". The listing shows the plugin's developer tier as Verified. In the Claude marketplace, that tier marks plugins that come from developers whose identity Anthropic has verified, so the label on Fingerprint is a statement about who the developer is.